A data engineer named Tomás has Claude Code audit a large set of SQL migrations from a scheduled job. The work that Claude hands off to run in the background takes about 25 minutes, and the job keeps ending without its findings.

In a `claude -p` run (Claude Code's non-interactive mode), background work is stopped by default 10 minutes after Claude's most recent turn, and its partial results are discarded. Work can outlast that cap only while a self-paced `/loop` wakeup is pending or a background command from the main conversation is running.

Tomás changes the cap with the `CLAUDE_CODE_PRINT_BG_WAIT_CEILING_MS` environment variable, which takes milliseconds. A value of `0` removes the cap:

```bash
CLAUDE_CODE_PRINT_BG_WAIT_CEILING_MS=0 claude -p "Audit the SQL migrations"
```